A logistics firm is moving its shipment-exception summarizer from the Claude API to Claude Platform on AWS. The developer's migration checklist has three open items: whether request throttling code needs new numbers, whether the billing runbook carries over, and whether the service can keep using Fast mode.

On throttling, the standard Claude API rate limits, which set the maximum number of requests over a period of time, also apply to Claude Platform on AWS. Code that paces requests is still needed there.

The runbook does need revising, because billing and limit management differ on Claude Platform on AWS. Its steps should be checked against the rate limit and quota guidance for that platform.

Fast mode does not carry over. It is not available on Claude Platform on AWS, so any part of the summarizer that depends on it has to be planned without it.